**While the autofix PR sits in review, production keeps erroring. How would I let the agent shut off the broken path?**

The Sentry autofix quickstart for Claude Managed Agents suggests a feature-flag extension for this. Give the agent a second custom tool with which it asks to turn off a LaunchDarkly flag covering the broken code path while the pull request waits for review.

Three conditions apply. The tool stays host-side like the existing `open_pull_request` tool, meaning your server answers the call. The flag key is fixed in config. Finally, the host waits for a person to approve, through a Slack button or a CLI prompt for example, before it calls LaunchDarkly. The approval matters because anyone able to trigger an error can start a session.